**Q: Ravio MCP: any tools for looking up jobs or locations?**

Yes, there is one for each. The Ravio MCP includes the lookup tools `find_benchmarking_locations` and `find_job_positions`. By name, the first finds benchmarking locations and the second finds job positions. The Ravio MCP is the connector from Ravio's listing in the Claude marketplace, and Ravio says that it securely connects Claude to Ravio's compensation benchmarks alongside your own pay and salary bands. Pricing a role is among the tasks that Ravio says you can do with it in a conversation. Using the connector requires an Admin, HR, Market Analyst, or Recruiter role on a paid Ravio plan.